**Structured outputs and strict tool use: the shared grammar pipeline**

Structured outputs and strict tool use (`strict: true` on tools) run on one grammar pipeline in the Claude Messages API. It stores no prompts or outputs and caches only the JSON schema, for up to 24 hours since last use. Both are "Yes (qualified)" for zero data retention (Legacy ZDR and EFS ZDR) and eligible for HIPAA readiness. Two cautions apply. Protected health information (PHI) must not appear in JSON schema definitions. Under Enterprise Frontier Safeguards ZDR (EFS ZDR, in beta), a customer-managed key turns off structured outputs with Claude Fable and Claude Mythos models.